Niklas Gustavsson, Chief Architect and VP of Engineering at Spotify, told Anthropic's Boris Cherny in an Office Hours interview that Spotify was keeping its quality metrics neutral while significantly improving its speed. He attached a warning: "But that does not come for free." Spotify had needed to invest in test automation, and he expected it would have to keep investing in reliability practices, some of which were changing as part of the transition. He saw a real risk of slipping on quality without very active investment.